**Q: I'm building a dashboard of Zoom quality metrics and I keep polling the Reports API for them. What should I be using?**

QSS is the recommended route for Quality of Service data, according to the rate-limits reference in the Zoom plugin from Anthropic's knowledge-work-plugins repository. QSS is push-based: it sends the data to the application, so the application does not have to keep asking for it. It streams telemetry via webhooks/WebSocket and pushes data 4-6 times per minute, which reduces the need for Reports API polling. The reference counts this among its best practices for staying within Zoom API rate limits and links to Zoom's QSS docs at https://developers.zoom.us/docs/api/rest/qss-api/.